A two-person startup that sells scheduling software to dental clinics wants a script that switches Claude on and off in its Slack channels. Before writing any code, the founder needs to know whether the company can use such an interface at all and how stable it is.

The interface is the Claude Tag API, which manages Claude Tag settings: whether Claude is on in Slack and how it behaves there. Only Claude Enterprise organizations can use it, so the first thing to check is the organization's plan. An organization that isn't on Claude Enterprise has no access to this API.

The API is also in beta, and its beta header is `experimental-claude-tag-2026-10-21`. In the Python SDK, the calls sit under the beta namespace, for example `client.beta.organization.claude_tag.slack_channels.list` and `client.beta.organization.claude_tag.slack_channels.update`.